The Google Cloud example deployment of Claude apps gateway, a working example rather than a supported production deployment, is made of these parts:

- A Cloud Run service or GKE Deployment that runs the gateway container
- An Artifact Registry repository for the gateway image
- A Cloud SQL for PostgreSQL instance, private IP only, which is the gateway's store for session state
- Secret Manager secrets for `gateway.yaml`, the JWT signing key, the OIDC client secret, and the Postgres URL
- A service account
- An HTTPS front end that you provide